**How long is the last quiz in the AI Fluency for students course? How many questions should I expect?**

I'm nearly through the AI Fluency for students course on Claude Academy and want to know what's waiting at the end. Is it a big exam?

**Answer:** It's short. The Claude Academy course "AI Fluency for students" closes with a final course quiz of 8 questions. Those 8 questions go back over material from the course: the 4D Framework, using AI as a learning partner and in career planning, and what it means to be the human in the loop. The quiz is listed at 6 minutes, and you need 80% or higher to pass it.